Once a verifier release supporting a new leaf version has been published, your Access Transparency log may switch to writing that version at any time, so the upgrade should happen right away. Leaf versions define which event fields enter each entry of the beta transparency log, and a release knows only those that existed at its release time. For leaf version `0x02`, the releases to run are `axt-verify` `v0.2.0` and later. Leaf version `0x01` is handled by all `axt-verify` releases.